**Q: Just checking before I run this: with the anthropics/healthcare fraud-detection skill, Claude writes the referral packets to disk and stops there, right? It isn't supposed to send them anywhere?**

That's correct. The fraud-detection skill's rule is to render for review. It has Claude write the packets to `$CLAUDE_HEALTHCARE_DATA/fraud-detection/out/`, where `$CLAUDE_HEALTHCARE_DATA` is the environment variable naming the parent data directory, and it instructs Claude not to send or publish them on its own. What happens to the packets after that is decided by the payer's SIU workflow, meaning the process run by the investigative team the referrals are written for.